**Self-test: Claude token counting, with answers**

The questions cover `messages/count_tokens`, the Claude API endpoint that returns an estimated `input_tokens` value for a request before it is sent.

**1. A job needs 8,000 counting calls in one minute. Which usage tiers allow that?**
Build and Scale. The limits in requests per minute are 5,000 on Start, 10,000 on Build and 20,000 on Scale, each tier double the one below.

**2. What do those 8,000 calls cost, and what if even 20,000 per minute is too few?**
They cost nothing, because token counting is free. The per-minute limit tied to the usage tier is what constrains it, and higher limits can be requested.

**3. A spreadsheet holds counts taken on Claude Opus 4.6. Can it size prompts for Claude Fable 5.1?**
No. Claude Opus 4.6 came before Claude Opus 4.7, whereas usage and billing on Claude Fable 5, 5.1 and 5.2 and Claude Mythos 5, 5.1 and 5.2 reflect the tokenizer introduced with Claude Opus 4.7. The old numbers should be used for neither cost estimates nor context window checks.

**4. How does the team in question 3 learn the size of the change for its own prompts?**
It submits an identical request twice, with `model` set to `claude-opus-4-6` and then to `claude-fable-5-1`, and compares the two `input_tokens` results.

**5. A conversation has thinking blocks, the model's reasoning, in three previous assistant turns. Are they counted?**
The model decides the answer. Models that keep all prior turns count them as input tokens. For models that keep only the last turn, the API removes them and they contribute nothing. Thinking in the current assistant turn does count.